Before designing an assistant for a 3D-printing workshop, an engineer wants to know which ceilings to plan around. The assistant will control printers through many tools with `strict: true` (strict tool use) and return reports in a fixed JSON shape.

Structured outputs on the Claude API compile JSON schemas, and more complex ones take longer. Three safeguards keep compile times from growing excessive:

1. **Explicit limit:** 256 tools with `strict: true` in each request. No other limit is explicit.
2. **Internal limits:** these cap the size of the compiled schemas. Exceeding them returns a 400 error, `Schema is too complex for compilation.`
3. **Timeout:** as the final limit, compilation is cut off at 180 seconds.

The engineer can check the first by counting, but a request within 256 can still hit the other two, and simpler schemas fix both. Some rules and limits differ on Claude 5.5 and earlier models.